Deep in a pharmacy inventory assistant sits a small function that pulls the product code and quantity out of each reorder call that Claude makes. It was written for Claude Opus 4.1 and has not been opened since. The developer's migration ticket for Claude Opus 5.6 lists the model ID, the thinking settings and the prompts, but not this function.

It belongs on the ticket. When moving Messages API code to Claude Opus 5.6 from Claude Opus 4.5 or Claude Opus 4.1, check how the code reads tool input, the arguments that the model supplies with a tool call. Only those two starting models carry this step. Trigger some reorder calls on `claude-opus-5-6` in a development environment and confirm that the function extracts the correct code and quantity before live orders depend on it.